A large text file doesn't arrive all at once in Claude Code, because a single call to the Read tool is capped at a token limit. Claude works around the cap by paging through the file with two parameters, `offset` and `limit`. If the cap doesn't suit your files, you can change it by setting the variable `CLAUDE_CODE_FILE_READ_MAX_OUTPUT_TOKENS`.